Which identifier a call needs in Claude Managed Agents (beta) depends on the job. Taking a file out of a session uses the ID returned when the resource was added or listed, a resource ID such as `sesrsc_01ABC...`. Narrowing a file list to one session uses a session ID such as `sesn_abc123` in `scope_id`. Mounting or downloading uses a file ID such as `file_abc123`. This Python code uses a session ID and then a file ID:

```python
files = client.beta.files.list(
    scope_id="sesn_abc123",
    betas=["managed-agents-2026-04-01"],
)
content = client.files.download(files.data[0].id)
```